**Could an outside contributor's pull request get admin on our Claude organization?**

*A reviewer flagged our federation rule. I believed fork PRs never matched repo-level subjects.*

They can match, depending on the pattern. In Claude's Workload Identity Federation, a rule's `subject_prefix` is an exact match unless it ends in `*`. For GitHub Actions, a trailing wildcard such as `repo:my-org/my-repo:*` also matches `pull_request` runs, including those triggered from forks. If that rule carries the `org:admin` scope, anyone able to open a pull request against the repository can mint a token with access to your entire organization.

Pin the subject to a protected branch:

```text
repo:my-org/my-repo:ref:refs/heads/main
```

Without the `*`, only that exact subject matches.